**Code review: a harness that rewrites history, migrating to Claude Fable 5.2**

*The change under review.* An agent harness calls the Messages API. Between requests, it shortens old messages in place. The migration patch switches the model to Claude Fable 5.2 and adds this setting and header:

```text
thinking.block_binding.prefix_mismatch_behavior = "drop_block"
beta header: thinking-binding-controls-2026-08-01
```

*Comment 1: why the patch was needed.* Claude Fable 5.2 has preserved thinking. Editing an earlier message, the tools, or the system prompt between requests invalidates the thinking blocks that come after the edit. The Messages API's default is to reject such a request, whereas the Message Batches API discards the blocks. The beta setting in this patch makes the Messages API discard them as well, so it does address the rejection.

*Comment 2: the cost is unmeasured.* In Anthropic's testing, losing earlier thinking on each turn led Claude Fable 5.2 to think again and emit more output tokens. That figure is a worst case, and the real increase tracks how often the harness edits past turns. Please record output tokens on our own tasks before we rely on `"drop_block"`.

*Comment 3: there is a better way to trim.* Our edits exist only to shorten the history. Context editing does that without the error, and so does compaction when it leaves no earlier turns after the summary. If we use one of those and otherwise only append, no thinking is lost and the cache hit rate stays high.

*Verdict.* Replace the in-place trimming with context editing or compaction, and keep `"drop_block"` only if an edit remains unavoidable and the measured cost is acceptable.